# How to report unacceptable behavior in anthropics/k12-teacher-skills

The Code of Conduct of anthropics/k12-teacher-skills, Anthropic's GitHub repository of agent skills for K-12 teachers, gives participants one contact for reporting misconduct. The steps below describe how to use it.

**1. Know who is covered.** The project commits to a welcoming and respectful environment for everyone who participates. The commitment does not depend on a person's level of experience, age, nationality, ethnicity, race, religion, disability, body size, personal appearance, gender identity and expression, or sexual identity and orientation.

**2. Compare what happened with the list of unacceptable behavior.** The Code of Conduct has five entries:

- Harassment, intimidation, or discrimination in any form.
- Trolling, insulting or derogatory comments, and personal or political attacks.
- Public or private harassment.
- Publishing others' private information without explicit permission.
- Other conduct that could reasonably be considered inappropriate in a professional setting.

An incident does not have to match one of the first four entries. The fifth entry covers behavior that the others do not name, provided that it could reasonably be considered inappropriate in a professional setting. Harassment counts whether it took place in public or in private.

**3. Write to support@anthropic.com.** The instruction in the Code of Conduct reads: "If you experience or witness unacceptable behavior, contact support@anthropic.com." The wording covers both the person who experienced the behavior and a person who only saw it happen.